**For our internal wiki: what's the release status and data retention story for adding files to Claude Managed Agents?**

The feature is in beta, under the header `managed-agents-2026-04-01`. That status is the same on all four supported platforms:

- Claude API
- Amazon Bedrock, where sessions get files without the Files API
- Claude Platform on AWS
- Claude Models on Google Cloud (Anthropic managed)

As for retention, the feature is not eligible for zero data retention (ZDR). One exception exists: self-hosted Managed Agents under Legacy ZDR. Sessions are stateful resources, and their transcripts persist until you delete them.